`phone:read` is the classic Zoom OAuth scope, or permission, whose associated APIs include recordings and voicemail. The Classic OAuth Scopes reference in the partner-built Zoom plugin, found in Anthropic's knowledge-work-plugins repository, places three recording APIs under it: Get user's recordings, Download a phone recording and Download a phone recording transcript. It also places four voicemail APIs there: Get user's voicemails, Get voicemail details, Get user voicemail details from a call log and Download a phone voicemail.